Noor and her manager both see a notice that the model they chose is unusually busy. She works with Claude Code in a terminal, he works in the Claude Desktop app, and his notice lacks the command that hers suggests.

Claude Code prompts a switch when one model is under particularly high load, since capacity is tracked per model. Noor's message reads like this example:

```text
Opus is experiencing high load, please use /model to switch to Sonnet
```

She runs `/model` and picks a different model. On Fable models, the message names Fable instead.

In a session that the Claude Desktop app runs, such as the Code tab or Cowork, the wording differs:

```text
Opus is experiencing high load. Switch to Sonnet.
```

Her manager changes models there with the app's model picker.